Two days before a launch, a tech lead at a small startup wants a fresh look at the code that handles incoming requests. He worries about security holes, and the one colleague who usually checks for them is on leave.

Claude Code can delegate a security review to a subagent, a helper agent that Claude hands a task to. The lead asks for this in plain language, naming the directory to examine and asking for the findings:

```text
use a subagent to review src/api/ for security issues and report what it finds
```

The words "use a subagent" request the delegation, `src/api/` sets the scope, and the last clause asks for a report of what turned up. He should replace `src/api/` with the path in his own project before sending the prompt.